The `actor` field of a List Effective Spend Limits row takes one of two forms, told apart by `type`. A `user_actor` is a user within the organization and has `user_id`, `name`, `email_address` and `deleted`. A `scoped_api_key_actor` is a scoped Admin API key acting on behalf of the organization and has `scoped_api_key_id`. The Claude API serves these rows at `GET /v1/organizations/spend_limits/effective`, for Claude Enterprise organizations only.